**Beyond capital calls and distributions, can the AngelList plugin for Claude look up things like closes or companies?**

It has tools for both, and for deployments and firms as well. The plugin's listing in the Claude marketplace shows each of the four in a get form and a list form:

```
get_close         list_closes
get_company       list_companies
get_deployment    list_deployments
get_firm          list_firms
```

Watch the plurals if you refer to the tools by name: the list form for companies is `list_companies`, and the one for closes is `list_closes`. The plugin is built on AngelList MCP, which AngelList describes as making a fund's operations queryable by prompt. The listing names these tools without describing their inputs.